Stable join/start behavior should come before any custom interface in a Zoom Meeting SDK app on Electron. A developer picks the default/full UI at the outset, gets meetings joining and starting reliably with it, and then moves on to a custom UI. That sequencing is recommended by the Meeting SDK Electron 5-Minute Preflight Runbook, which ships in the Zoom plugin in the anthropics/knowledge-work-plugins GitHub repository.